**I've been reading about Railway and I assumed it's a thin layer that resells someone else's cloud. Is that right?**

Railway's own description says otherwise. In its Claude Marketplace listing, Railway calls itself the all-in-one intelligent cloud provider for developers and says it builds, deploys, networks and scales your project on infrastructure that it runs itself. The starting point is either code you bring or a template you pick. Railway frames the division of labor this way: it focuses on the infrastructure so that the developer can focus on building.